The restrictions that the Claude API applies to cloud sandboxes with `limited` networking in Claude Managed Agents (beta) reach beyond API keys. Claude API access tokens and other Claude credentials can also fail on the restricted calls. A call of that kind, whichever type of credential it carries, is kept working by moving it out of the sandbox.